A freelance consultant is on a Zoom call with a client and wants to show how he speaks prompts to Claude Code. His terminal isn't listed in the macOS Microphone settings, and he doesn't remember its identifier, so he considers typing the reset command with nothing after it.

He should wait. When fixing Claude Code voice dictation on macOS, `tccutil reset Microphone` can be run without a bundle ID, but that form revokes microphone access from every app on the Mac, including apps like Zoom or Slack. Each app then has to request access again the next time it is used, so the command shouldn't be run during an active call. The narrower form, `tccutil reset Microphone <bundle-id>`, names the terminal by its identifier, for example `com.googlecode.iterm2` for iTerm2 or `com.apple.Terminal` for the built-in Terminal.